Comparing an organization's rate limits with those of its workspaces means reading two kinds of Admin API entries, and both changed in the same way in Claude API version `2026-10-21`. So did the response returned after a workspace's rate limits are set. In each of the three, `group_type` was removed. A comparison script running on that version gets the value from `group.type`.